**Q: Trigger phrases for the Zoom plugin's phone skill?**

The `build-zoom-phone-integration` skill, the Zoom Phone reference in the partner-built Zoom plugin in Anthropic's knowledge-work-plugins repository, declares ten triggers in its front matter:

```yaml
triggers:
  - "zoom phone"
  - "phone smart embed"
  - "zoom phone api"
  - "zoom phone webhook"
  - "call history"
  - "call handling"
  - "zoomphonecall"
  - "zoomphonesms"
  - "phone crm integration"
  - "call element"
```

Some of them name the product or one of its surfaces, such as "zoom phone api" and "phone smart embed". Two, "zoomphonecall" and "zoomphonesms", match the URI schemes used for click-to-dial and SMS launch. The list also has phrases about call data and configuration that never mention Zoom: "call history", "call handling" and "call element".